**Parsing project tags errors without assuming a code exists**

Code that logs failures from the beta project tags endpoints of the Claude Admin API should check that the `details` object exists before reading from it. All errors follow the standard error shape, but `404` errors and most others omit that object. Many `400` and `403` responses include it, nested under `error`, with a short reason such as `unknown_tag_key` or `ip_not_in_allowed_range`. The full path to that reason is `error.details.error_code`.